The way a Claude Code policy and a Claude Desktop policy combine on a machine can shift through an edit to a single key. For that reason, when a guide for Claude Desktop on third-party (3P) calls for a new key and the machine already has Claude Code managed settings (Claude Code's administrator policy), the administrator adds the key to those settings and leaves the combining behavior alone. The key that must remain in its current state, whether set or unset, is `parentSettingsBehavior`.